**Our Agent Skills already passed security review. Isn't that enough to ship them to production?**

No. A security review checks whether a Skill is dangerous, but a harmless Skill can still make your agent worse. An Agent Skill is a directory holding a `SKILL.md` file plus any bundled files that Claude uses for a workflow. It can hurt agent performance in three ways: it fires on the wrong queries, it clashes with Skills you already run, or its instructions are poor. For that reason, an enterprise should make evaluation a requirement for every Skill ahead of any production deployment, in addition to the security review.